**Fields of an `mcp_servers` entry (Claude Managed Agents)**

Each entry of `mcp_servers` in a Claude Managed Agents Create Agent request (`POST /v1/agents`, beta, header value `managed-agents-2026-04-01`) describes one MCP server with three fields. `type` is always `"url"`. `name` is a unique string of 1–255 characters, which `mcp_toolset` configurations use to refer to the server. `url` is the server's endpoint URL, limited to 2048 characters. The fragment below shows only the entry; the full request also needs an `mcp_toolset` in `tools` that references it.

```json
{
  "mcp_servers": [
    {"type": "url", "name": "tickets", "url": "https://mcp.example.com/mcp"}
  ]
}
```